**Q: I assumed a company like Panorama would want an AI tool that learns from its users' interactions, since it would keep improving. Wasn't that part of the appeal?**

The opposite was true for Panorama, the K-12 education company that chose Claude in Amazon Bedrock. John Kennedy, formerly founder and CEO of Mesa (acquired by Panorama in 2023), explained in Anthropic's case study: “Standard AI tools that improve by learning from user interactions simply cannot be used with sensitive student data due to privacy concerns.” The case study gives this as the reason that security was critical to Panorama's choice of model.